When a client cancels a consultation, a freelance developer's booking tool should remove the matching Zoom call. Her first attempt looks for details in the reply and finds none, so she wonders how to tell that it worked.

According to the meeting-lifecycle example in the partner-built Zoom plugin (anthropics/knowledge-work-plugins), a meeting is removed with a DELETE request to `https://api.zoom.us/v2/meetings/{meetingId}` carrying a Bearer token:

```bash
curl -X DELETE "https://api.zoom.us/v2/meetings/93123456789" \
  -H "Authorization: Bearer ACCESS_TOKEN"
```

A successful DELETE returns 204 No Content, so the status code is the signal of success. The example's Node.js `deleteMeeting` function ends this way:

```javascript
// DELETE returns 204 No Content on success
return response.status === 204;
```

Her tool can use that boolean result instead of reading a response body.